Retrieving from an organization's agent context graph, correcting or extending that graph, and recording sessions are three capabilities that one Claude marketplace listing names together. The listing offers them as the means of grounding coding agents in the organization's knowledge. All three belong to AWS Context, the plugin from Amazon Web Services.